Restricting the domains that Claude's `web_search` and `web_fetch` tools reach calls for a beta header in only one of the two APIs that offer it. Messages API requests that set `allowed_domains` or `blocked_domains` have no required beta header for this feature. Managed Agents, where web domain restrictions are in beta, needs exactly one, and its value is `managed-agents-2026-04-01`.